**A blank screen before the reply begins**

Users of a chat product built on the Claude API may complain that nothing appears for a while after they press send. Part of that pause comes from input: every token the prompt cache does not cover lengthens it, and a block resent on twenty calls lengthens it twenty times. Reducing uncached input shortens this pause, which is called time to first token (TTFT). The reduction counts as a latency fix where this opening pause, and not total task time, is the concern.